A health-data researcher is tired of waiting on queries before she can see how patients are actually treated over time. She wonders whether anyone has found a way to simply ask questions of a dataset. Allison Candido, Chief Technology Officer of Flatiron Health, describes that shift on Anthropic's healthcare solutions page, among customer statements about Claude: "For the first time, our researchers can truly converse with our datasets - scrutinizing treatment patterns, understanding real-world disease trajectories, and generating novel insights that simply weren't accessible before." Candido names three things Flatiron's researchers now do in that conversation: examine treatment patterns, follow how diseases progress in the real world, and produce insights they could not reach earlier. The account is Flatiron Health's own report of its experience.